**Authorization error with a newly created Bedrock API key**

An administrator can create an Amazon Bedrock API key successfully, put it in the managed configuration for Claude Desktop on 3P, and still see requests fail with an authorization error. That happens when the key's underlying IAM principal lacks permission for one action: `bedrock:CallWithBearerToken`. Allowing it is a requirement of the bearer token approach, in which the key comes from the Amazon Bedrock console and nothing has to be installed or prepared on individual devices.